**Log on as a service** is a Windows user right that can affect Claude Desktop on third-party (3P). If an organization assigns this right through Group Policy or MDM (mobile device management), the policy can stop Claude's virtual machine from starting. That virtual machine runs on the device for tasks, so this policy is one of the items to check on Windows devices before rollout.